**Q: How is confidentiality handled for invention disclosures in the ip-legal plugin's intake skill?**

The `invention-intake` skill in Anthropic's claude-for-legal repository treats invention content as inherently sensitive. It notes that invention disclosures are particularly common candidates for clean-team or heightened confidentiality at the time a matter is opened. Two instructions to Claude go with that. First, Claude is to respect the confidentiality marking recorded in `matter.md`, the file that holds the active matter's specific context and overrides. Second, it is not to summarize, quote, or reference invention content outside privileged channels.